**A museum poster with tiny footnotes**

Footnotes on a huge poster photo may be readable on screen yet lose legibility by the time Claude Sonnet 5.6 processes them, because too-large images might be shrunk first. The developer can resize the photo in advance, crop it, or do both. A crop that discards the illustration the footnotes describe would go too far, since important surroundings should survive. These recommendations on text and resizing belong to the image quality guidance for Claude vision.